**Q: My invite script for our Claude API organization came back with `already_member`. What is it telling me, and how do I find out who it's about?**

A: In the Claude API's organization Invites resource, `already_member` is an HTTP 400 error meaning that the email address already belongs to a user in the organization. The person behind that address is in the organization now. To see who it is, read the error message, which names the user. The error's `details` object has the type `AlreadyMemberErrorDetails` and repeats `error_code: "already_member"`. It is a different case from `invite_already_exists`, which reports a pending invite for the address rather than an existing user.